**Onboarding note: assigning Claude 101 to a mixed team**

**Situation.** A department is bringing Claude into daily work. Some staff have never sent Claude a message, and others have used it for a while. The proposal is to assign everyone Claude 101 from Claude Academy.

**Why one course covers both groups.** Claude 101 is aimed at anyone getting started with Claude at work. Newcomers follow a guided path from first message to confident daily use. Staff who already use Claude get a structured tour of projects, artifacts, skills, Connectors, Enterprise Search, and Research.

**What matters most for this department.** The staff want Claude working with their tools, the company's knowledge, and the web. Connectors, Enterprise Search, and Research are the features for that, and the course covers all three.

**Plan constraints on hands-on practice.** Research requires a paid plan: Pro, Max, Ultra, Team, or Enterprise. Enterprise Search is narrower and is available only on Team and Enterprise. Staff who hold individual Free, Pro, Max, or Ultra accounts can take the course but cannot try Enterprise Search themselves, and those on Free cannot try Research either.

**What the ending adds.** Because the department spans several jobs, the final part is relevant: Claude 101 finishes with role-based use cases. It also tours Claude Code, Claude Tag, Claude Design, Claude for Microsoft 365, and Claude in Chrome, which introduces staff to five further Claude products.